A virtual events producer has two ideas for an awards night held over video. One is a stage that fills the whole screen. The other is a decorative overlay on the host's own camera picture. She asks her developer whether these are the same job.

They are two separate Zoom App types in the In-Meeting Apps guide of the Zoom plugin, which lives in Anthropic's knowledge-work-plugins repository. The stage is an immersive app, which uses the full-screen Layers API, and its key APIs are `runRenderingContext` and `drawParticipant`. The overlay is camera mode, described as a virtual camera overlay. Both types use `runRenderingContext`, and the `view` value differs:

```javascript
// Immersive app
await zoomSdk.runRenderingContext({
  view: 'immersive'
});

// Camera mode
await zoomSdk.runRenderingContext({ view: 'camera' });
```

In this code, `zoomSdk` is imported from `@zoom/appssdk`.